Both agents in Claude for commerce, the open-source blueprint for building commerce agents on Claude, stop short of finishing a consequential write themselves. The shopping agent talks to a business's systems through a backend interface that has no method for placing an order or moving money. The merchant agent, which serves the people running the store, can only stage changes such as a price change or a listing update, and each one takes effect after a person approves it outside the conversation.